Escalating hard decisions from a working model to a stronger one is possible in three places on Anthropic's products. Claude Code supports it, and a Claude Managed Agents session gets it when the session is given an advisor. For direct Claude API calls, the developer includes a tool in the request so that the executor (the model doing the work) can ask for help. That tool is the advisor tool, which is in beta.